Henrik teaches a shell scripting workshop, and this term his students write hook scripts for Claude Code plugins. He is drafting a review checklist and wonders which items an automated tool could already cover.

`hook-linter.sh`, from the hook-development skill of the plugin-dev toolkit (anthropics/claude-plugins-official on GitHub), makes ten checks on a hook script. It looks for a shebang line and for use of `set -euo pipefail`. It checks stdin input reading, input validation and proper error handling. It examines variable quoting, which is there for injection prevention, along with exit code usage and whether error output goes to stderr. It also checks for hardcoded paths and detects long-running code.

Henrik has each student lint their script before submitting it:

```bash
./hook-linter.sh my-plugin/scripts/my-hook.sh
```